"Prompting Claude Fable 5.2" is Anthropic's model-specific prompting guide for Claude Fable 5.2, and it also applies to Claude Mythos 5.2. It covers ten differences from earlier models: effort calibration, finishing long tasks, approvals, code ownership, user-facing progress updates, subagent delegation, caution that builds up, prompts and harnesses designed for earlier models, final reports, and safeguard refusals.